**Two responders press the same button**

At a bus-tour operator, two support leads handle the same report and click "log this person out" seconds apart. The developer considers adding a lock to prevent double submissions.

No lock is needed for the Admin API member sign-out, `POST /v1/organizations/users/{user_id}/sign_out`, which is in beta for Claude Enterprise. Repeating it is safe in each case:

- When nothing is left to end, the request still returns 200.
- When the person has gained a session, trusted device, or OAuth token since the first request, the later one ends it.
- When an attempt returns 503, a service that the request needs is temporarily unavailable. What it already ended stays ended, and sending it again ends the rest.

Each repeat goes through the rate limit that Admin API endpoints share, so the tool should still honor `retry-after` on a 429.